When does a reviewer get asked again? In Anthropic's example approval logic for the browser toolset (beta, Python and TypeScript SDKs), a changed member, page URL or input triggers a new question, and so does every gated call on a tab that has no URL or isn't `http` or `https`, because such a tab has no web origin. Otherwise the earlier yes is found in the `granted` set, using your own `ask_user()` function only for new keys:

```python
if page is None or urlsplit(page).scheme not in ("http", "https"):
    return ask_user(question)
key = (name, page, detail)  # detail is the escaped input
if key not in granted and ask_user(question):
    granted.add(key)
return key in granted
```